**Question:** A friend told me to tap the gear in the Claude Android app so I could upgrade to Pro, but I swear there's no gear anywhere. I see a little picture of me at the bottom of the side menu and that's it. Am I on the wrong screen?

**Answer:** You're on the right screen, and that picture is the thing to tap. In Claude for Android, the way into Settings sits at the bottom of the side menu, and it can take one of three forms: a gear, your initials, or your photo. All three open the same Settings page, where you can begin signing up for Claude Pro.